**Q: I put an agent-type hook on `PermissionRequest` in Claude Code so it could approve or reject tool requests for me. After updating, I just get an error. What broke?**

Nothing broke; the hook wasn't able to make that decision in the first place. An agent-type hook's answer could never allow or deny a permission request, so Claude Code 2.1.280 (September 22, 2026) stopped running agent-type hooks on `PermissionRequest`. In their place, the release began showing an error that points you to command or http hooks. To resolve it, rewrite your `PermissionRequest` hook as a command hook or an http hook.